The cost report for a veterinary clinic's phone-triage assistant never matches the invoice. The developer's script counts the pet owner's words and Claude's spoken reply, but the assistant also looks up patient records through functions passed to the Claude API.

Tool use brings billable tokens from four places that the script misses:

- The `tools` parameter, which carries each tool's name, description and schema.
- `tool_use` content blocks, which count in both requests and responses.
- `tool_result` content blocks, which count in requests.
- A special system prompt that enables tool use, which the API includes automatically when `tools` is used.

The last item never appears in the developer's own code, and its size depends on the model and the `tool_choice` value. All four add to the normal input and output tokens that determine a request's total cost.